**Q: My chatbot has no constraint on where Claude runs. Should I still set `inference_geo` to "us", or leave it alone?**

With no location constraint, `"global"` is the value that fits. It is the API's default, and it lets inference run in any available geography for optimal performance and availability. The other value, `"us"`, confines inference to US-based infrastructure, so pick it when inference must run only there.

Price differs too: on Claude 4.6 and later models, US-only inference costs 1.1x the standard rate across input tokens, output tokens, cache writes and cache reads, while global routing uses standard pricing.

One caveat about leaving the parameter out: a request without `inference_geo` falls back to your workspace's `default_inference_geo`, so check what that setting holds. Explicitly sending the parameter requires a Claude 4.6 or later model.